`/duplicate-contacts` is a slash command in Windsor.ai for CRM, a Claude marketplace plugin that works with customer relationship management (CRM) systems through Windsor.ai. The command lists contacts that share an email or a phone number, and it also lists contacts that have no email. The plugin's listing states that the command is meant for CRM cleanup.